Real-time language translation can help a person communicate or make sense of aspects of the world around them. Anthropic named this capability "multilingual processing" and listed it beside multi-platform support, vision capabilities and advanced reasoning on July 16, 2024. All four were presented as features of the Claude Android app, released that day with Claude 3.5 Sonnet included.